BannerWise, Banner Health's Claude-powered enterprise AI platform, went from project approval to a functioning proof of concept in less than 30 days. Banner's technology teams deployed Claude within the organization's own AWS infrastructure, on a stack built with Amazon Bedrock. The purpose of that arrangement was to ensure that patient data never left Banner's secure environment, which Anthropic's case study calls a critical requirement for healthcare.